Plain WS should never be used when a Claude Code plugin connects to a Model Context Protocol (MCP) server; the connection should be WSS, the secure form of WebSocket. Beyond that, the setup should have connection timeouts, a buffer for messages while disconnected, logic for reconnecting, and a heartbeat/ping-pong. Together these are the five best practices for the WebSocket server type given in the plugin-dev toolkit's MCP server types reference.